For a month-end tally, a landscaping-quote platform needs to touch every Claude Managed Agents session it has run. The draft script uses a recursive function that fetches a response, pulls out a token, and calls itself again.

The Claude SDK makes that function unnecessary. Its auto-paginating iterator follows `next_page`, the cursor for the following page of results, on the caller's behalf. In Python:

```python
total = 0
for session in client.beta.sessions.list():
    total += 1
```

The Go SDK's equivalent is `client.Beta.Sessions.ListAutoPaging()`. The Sessions API behind both calls is in beta.

The iterator moves in one direction, which suits a tally. If the platform later adds a screen that steps back to earlier results, that code has to read `prev_page` from the `GET /v1/sessions` response and supply it as the `page` parameter by hand.